HubSpot's teams, before adopting Claude, had too much manual work competing for too little time. Engineers spent significant hours on migrations and maintenance. Marketing struggled to hold context consistent across campaigns, and customer success managers could not extend personalized guidance past their highest-priority accounts. According to HubSpot's case study, the company's distributed codebase, made up of thousands of services interacting daily, also slowed large-scale migrations and the work of understanding unfamiliar code.